# Design note: who controls changes in Intuit QuickBooks in Claude

Intuit QuickBooks in Claude is a plugin, offered in the United States on web and desktop, through which Claude can change a business's QuickBooks records. The user decides when Claude must ask first, tool by tool, in connector settings, and changes are logged.

## Where the prompt disappears

Several choices let Claude make changes without asking each time:

- selecting "Always allow"
- selecting "Allow for all scheduled runs"
- using Auto mode or Skip mode

"Always allow" is not confined to edits such as categorizing. It is also offered for actions that send or delete items. On Team and Enterprise plans, Owners and Primary Owners can limit it.

Rules are a second path to unprompted changes. A vendor rule tells Claude how to categorize a vendor, as in "My web hosting bill is always software." If the user approves a rule that adds transactions automatically, later matches go in with no further question.

## Why review matters

The catch-up tasks touch many records: categorizing a backlog, matching transactions to invoices and bills, and reconciling accounts against bank statements. Claude can make mistakes in this work, so each change should be checked before approval, and financial or tax decisions should go to a qualified accountant.

## Ending access

What gets shared with Claude is the user's choice, and disconnecting is possible at any time. At claude.ai/plugins, the user finds "Intuit QuickBooks," clicks the "..." button, and clicks "Disconnect." Intuit's privacy statement, at intuit.com/privacy/statement, gives details on how Intuit handles the data.